**Briefing: spend limits and increase requests in the Claude platform's organization API**

*What a spend limit is.* A `SpendLimit` object describes one configured cap on metered spend, covering a single scope and a single period. It can be recognized by its `type`, which is always `spend_limit`, and it is identified by a unique tagged `id` in the form `spl_...`.

*Currency and timestamps.* The `currency` field is the ISO 4217 code of the organization's billing currency, and it is the unit for the limit's `amount`, the size of the cap. The time of creation is in `created_at` and the time of the last modification is in `updated_at`, each as an RFC 3339 datetime.

*Reading increase requests.* Requests to increase a spend limit have their own path. A `GET` on the collection lists them with the most recent first, and adding a request's ID retrieves that one request.

```
GET /v1/organizations/spend_limit_increase_requests
GET /v1/organizations/spend_limit_increase_requests/{spend_limit_increase_request_id}
```

*Deciding increase requests.* A pending request is resolved by a `POST` to a subpath of the request. The `/approve` subpath approves it and the `/deny` subpath denies it.

```
POST /v1/organizations/spend_limit_increase_requests/{spend_limit_increase_request_id}/approve
POST /v1/organizations/spend_limit_increase_requests/{spend_limit_increase_request_id}/deny
```

All four endpoints sit under `/v1/organizations/spend_limit_increase_requests`, and the three that act on a single request take `spend_limit_increase_request_id` in the path.